**Running the Claude SDK in a browser: a code review**

A teammate proposed a small web page that calls Claude directly from the browser, and the change included this option in the SDK instantiation:

```
dangerouslyAllowBrowser: true
```

**Reviewer:** This line is correct. Since August 22, 2024, the Claude API has returned CORS headers in its responses, which is what makes it possible to use the SDK in browsers. Browser usage still has to be switched on, and `dangerouslyAllowBrowser: true`, set when the SDK client is created, is the switch.

**Author:** The page lets Claude call tools. Do I need a beta header for that?

**Reviewer:** No. Tool use came out of beta on May 30, 2024, across the Claude API, Amazon Bedrock, and Vertex AI, and it needs no beta header. Leave it out.

**Author:** We resend the same long prompt each time, so I want prompt caching too.

**Reviewer:** That fits. Prompt caching caches and reuses prompt content, cutting costs by up to 90 percent and latency by up to 80 percent. It arrived as a beta on August 14, 2024, but the Claude API has offered it without a beta header since December 17, 2024.

**Author:** How do we keep this project's spending separate?

**Reviewer:** Use Workspaces, which the Developer Console gained on September 10, 2024. They let you group API keys, set custom spend or rate limits, track usage by project, and control access with user roles.